`/explore-data` is the command in Anthropic's Data Analyst plugin that profiles a table or uploaded file to show its shape, quality and patterns. Its tips recommend it for the first encounter with a new dataset, saying that the command "gives you the lay of the land before writing specific queries". The suggested order is an overview first and targeted queries afterward.

```
/explore-data <table_name or file>
```